When a video is finished, a user may still need to set its thumbnail, add collaborators and export it. For videos made in Tella, a tool for recording and sharing screen recordings, demos, tutorials and talking-head videos, these steps can be completed without leaving Claude. The integration that provides them is the Tella connector from the Claude marketplace.